**Troubleshooting: the result is gone after an MCP connection drops**

*Applies to:* Model Context Protocol (MCP) clients and servers that follow SEP-2575 ("Make MCP Stateless", Final, created 2025-06-18) over HTTP. The proposal is a historical record of the accepted design, so confirm requirements against the current specification.

*Symptom.* A long tool call streams its response as server-sent events (SSE). The network drops midway, the client reconnects with `Last-Event-ID`, and the stream does not continue.

*Cause.* This is the designed behavior. SEP-2575 removed `Last-Event-ID` resumption, since supporting it means holding per-request state on the server through connection failures, the opposite of being stateless by default. Each HTTP request has its own response stream, and a server MUST treat the closing of that stream as cancellation of the request. A connection drop thus cancels the call implicitly.

*Fix.* Move the workload to the tasks primitive. Work that needs durability or resumability MUST use tasks, which offer explicit mechanisms for fetching results after the connection has dropped. Remove the `Last-Event-ID` reconnection logic.

*Related symptom: change notifications stop arriving.* A `subscriptions/listen` subscription, the long-lived channel for notifications outside any specific request, has no completion result, but it does end. Check these three causes:

1. The client cancelled it, by closing the SSE stream on HTTP or by sending `notifications/cancelled` on STDIO.
2. The underlying connection closed through an HTTP timeout, a TCP disconnect or a STDIO process exit.
3. The server tore it down, for example while shutting down.